# Matching a need to a Claude Code slash command (August 2025 additions)

Slash commands are typed into a Claude Code session and begin with `/`. During August 2025, several were added or extended. The pairs below start from what a user wanted to do.

*"Something seems wrong with my context and I want to investigate."* The `/context` command was added in 1.0.86 on August 22, 2025 to help users debug context issues on their own. Users on Bedrock and Vertex received it later, when 1.0.126 (September 26, 2025) enabled it for those platforms.

*"I want to see the current task list."* Version 1.0.94 (August 27, 2025) added `/todos`, which listed the current todo items.

*"I need to change a memory file that another one imports."* As of 1.0.94, `/memory` allowed direct editing of all imported memory files. That release also carried a platform change for Vertex, which gained support for global endpoints for supported models only.

*"Claude Code should check with me every time before using a certain tool."* Ask permissions, released in 1.0.72 on August 11, 2025, were configured through `/permissions` and made Claude Code always request confirmation for the specific tools chosen.

*"I want the session to teach me as it goes."* This need matched a feature called output styles. Version 1.0.81 (August 14, 2025) released them and included two built-in educational styles, one named "Explanatory" and the other "Learning".